When a Claude Code plugin agent's instructions are drafted, they should address the agent directly: "You are..." and "You will..." are the recommended forms, while "I am..." and "I will..." are the forms to avoid. The text in question is the system prompt, which is the Markdown body below the YAML frontmatter of the agent file. This preference for second person over first person is guidance from the agent-development skill in the plugin-dev toolkit, published in anthropics/claude-plugins-official.